Connectors for workplace tools are included in the Claude Enterprise plan. They link Claude to Google Drive, Gmail, Google Calendar, GitHub, Microsoft 365, and Slack. Once connected, Claude can search and retrieve context from the organization's existing documents, emails, calendars, and team communications, with no manual uploads needed.